**Reading a field the Rust SDK doesn't know**

Fields unknown to the Anthropic SDK for Rust are not lost: they stay on the value and are sent back with it. To look at one, call `unvalidated()` on the call or index into a JSON conversion of the value, adding the `serde_json` crate to your program:

```rust
serde_json::to_value(&value)?["name"]
```

These approaches replaced two methods that version 0.3.0 (2026-12-18) took off the types, namely `field()` and `extra_fields()`.